An orchestra's Java back office already lets Claude run shell commands, declared in one typed line:

```java
.addTool(ToolBash20250124.builder().build())
```

Next, Claude should correct programme notes stored as text files. The developer would rather not assemble a loose map of strings for this second ability and looks for a typed class.

The fit is the Claude API text editor tool, whose JSON declaration is `{"type": "text_editor_20250728", "name": "str_replace_based_edit_tool"}`. The Java SDK exposes a typed builder for it, `ToolTextEditor20250728`, in `com.anthropic.models.messages`, the same package that holds `ToolBash20250124`. The other statically typed SDKs name their text editor class by the same pattern.

The tool takes no `input_schema`, because its schema is built into the model. The Java application carries out each `view`, `create`, `str_replace` or `insert` request locally, confines the `path` to a fixed project root, and answers with a `tool_result`.